An engineer building a coding tutor on Claude Managed Agents wants live reply text plus an indicator when the agent starts thinking. She enabled live text on one connection, opened a second, and saw none there. Then she tried asking for live updates of another event type and got a 400 error.

Both symptoms follow from the opt-in rules for event deltas (beta), the feature that previews events before they are complete. Opt-in applies to each stream connection separately. Every connection needs the `event_deltas[]` query parameter, repeated once per event type:

```text
GET /v1/sessions/{session_id}/events/stream?event_deltas[]=agent.message&event_deltas[]=agent.thinking
```

Only two values are accepted: `agent.message` and `agent.thinking`. Anything else returns a 400 error. A request carrying more than 100 values also returns a 400. She adds the parameter to both connections and removes the unsupported type.